**Keeping added slides consistent with a deck or template**

Someone who adds to an existing PowerPoint deck or template may want the additions to match what is already there. Anthropic's changelog describes a product that handles this by following both the look and the conventions of whichever deck or template is being added to, and by taking the person's own templates as its starting point. That product is Claude for PowerPoint.